**When a cluster policy can't grant 6 GiB per server**

A Kubernetes quota or policy that allows less than 6 GiB per server stops self-hosted Claude Managed Agents 0.20.0 from starting. Raising the cap to 6 GiB for each server solves it. If the cap has to stay, you can run with the previous memory limit, and the previous session size limit stays in force along with it. To do that, give the chart value `server.resources.limits.memory` the value `4Gi`.